HIPAA eligibility doesn't extend to async tools in Claude Managed Agents. The restriction isn't particular to async tools, since it applies to all Managed Agents sub-features. A session created without `async_tools` enabled is therefore no more eligible than one with it. Async tools are the beta feature that lets an agent keep working and replying while its built-in, MCP, and custom tool calls run.